**What schema does a no-argument tool get next to a background tool?**

*Beginner with Claude async tools. One tool takes nothing and returns instantly, and the other is slow. How do the two definitions look?*

Both are ordinary tool definitions. Anthropic's Python async tool loop example has this pair:

```python
{
    "name": "run_tests",
    "description": "Run the test suite of one package. A run takes minutes.",
    "input_schema": {
        "type": "object",
        "properties": {
            "package": {"type": "string", "description": "The name of the package"}
        },
        "required": ["package"],
    },
},
{
    "name": "list_packages",
    "description": "List the packages in the repository.",
    "input_schema": {"type": "object", "properties": {}},
},
```

`list_packages` accepts no input, so its schema is an object with empty `properties`, and the loop answers it right away. `run_tests` runs in the background, requires a string `package`, and mentions its duration in the description.